A family weighing Tinyphone, which keeps only chosen apps on an iPhone, has other routes to consider. For a child there are kid phones (Gabb, Bark Phone, Pinwheel, Troomi), and for an older parent there is Jitterbug. Dumb phones (Light Phone, Wisephone, Punkt), Screen Time and Assistive Access are further options. Tinyphone's plugin in the Claude marketplace sets the product against all of these in its `tinyphone-compare` skill.